**New here. When the merchant agent from commerce-agents writes ad copy, where do the product claims come from? And how does it know our tone?**

Product facts have two allowed origins under the marketing-campaigns skill in anthropics/commerce-agents: the listing record, fetched with `get_listing`, and the operator, meaning the staff member working with the agent. Claude is told to leave out any spec, savings amount or superlative that neither of these supplies. A discount figure that appears in no listing and that you never mentioned stays out of the ad.

For tone, the rule applies when no brand voice is saved and tone matters. In that case the skill has Claude ask once and keep using your answer from then on.